**Build variance: the noise that eval repetitions miss**

Hill-climbing a Claude-powered app means running a fixed eval, reading the failures, changing something, and running again. Each changed version is a *variant*, and each repeated run of the eval is a *rep*. Confidence intervals computed over reps normally indicate whether a score change is real.

That reasoning breaks when a stochastic generation step sits between the thing being tuned and the score. In such flows the prompt under iteration builds an artifact, such as a memory store, a retrieval index or a synthesized corpus, and the eval scores reads against that artifact. The build varies from run to run, and this variation can be larger than the noise of scoring.

Suppose the artifact is built once per variant and all reps read that one build. The reps and their intervals then describe only how much the score moves when a fixed build is rescored. The build's own variance gets a single sample per variant, so no gate in the loop can see it.

One climb shows the size of the problem. Three builds of an identical prompt spanned about 7 points, while rescore noise on the train mean was near ±1.4. Every edit had been judged against one baseline build, and the loop could not distinguish any edit from the default.

The measurement belongs before round 1. Rebuild the baseline artifact two or three times, leave the prompt unchanged, and score every build in the same way. The spread among these no-change rebuilds is the floor that the effect of a single edit must clear.